File and artifact IDs in the Claude Compliance API have two origins for Claude Enterprise organizations. The chat messages endpoint provides them in each message's `files`, `generated_files` and `artifacts` arrays, and the project attachments endpoint provides them for project-level uploads. Which endpoint to call next depends on that origin and on whether you want the content or only metadata. Files and artifacts are otherwise not listed independently, apart from the artifacts that List code artifacts returns, such as Claude Docs documents.